The monthly recap is a Claude feature that shows how a user works with Claude each month. Anthropic announced in its Claude changelog that the recap had become generally available and could now be opened in the Claude iPhone and Android apps, as well as on the web. The announcement came with a caveat: the recap was still rolling out, so it might not yet appear on every account.